**Of the Verification Portal steps for Amazon Bedrock ZDR, which ones can an admin skip on a repeat visit?**

Only one. If your company has already accepted the **Platform Zero Data Retention terms**, the admin doesn't accept them again, and linking the account is enough.

The other two steps are always required. The admin signs in to the chosen organization even when the browser is already signed in, and links the AWS account even when it's already linked to that organization. If the portal asks what the account is used for, the answer is **Customer use**. Everything must be done within 10 minutes of the portal opening. When the terms for zero data retention (ZDR) don't appear in the portal at all, contact your Anthropic account team.